**Q: If we publish canonical datasets and metric definitions, won't that be enough to keep an analytics agent on the right data?**

No, not in the experience of Anthropic's data team. In its June 2026 article on self-service analytics with Claude, the team reported that data foundations only hold when canonical models and metric definitions are enforced in three ways. Tooling structurally routes the agent to them first. CI makes changes that bypass them fail review. A mandate requires downstream teams to build on the governed layer or explain why not. Without enforcement, the team says, governance quickly decays back to the multiple-candidates problem, in which several plausible but subtly different datasets exist for one concept and the agent can't map the question to the correct one.